**How do I stop Claude from swapping models on me when Fable flags something? I'd rather decide myself.**

Turn off automatic model switching, which is enabled by default the first time you select a Claude Fable model:

1. Go to Settings > Capabilities. In Claude Code, go to Config > MODEL & OUTPUT.
2. Toggle **Switch models when a message is flagged** off.

From then on, a blocked request on Fable 5.2, Fable 5.1, or Fable 5 pauses the conversation instead of moving to another model. The safeguards still block requests; you just control the next step. You can edit your message and retry on the same Fable model, or manually send the same message to a less capable model.